**I'm new to this. What does the basic shape of an RTMS-plus-AI program look like in the Zoom plugin's examples?**

Every AI integration example in the RTMS skill of the Zoom plugin (anthropics/knowledge-work-plugins) follows one skeleton. It imports the `@zoom/rtms` SDK, registers a webhook handler, returns early for anything that is not an RTMS start event, creates a client, sets parameters and data callbacks, and joins last:

```javascript
import rtms from "@zoom/rtms";

const RTMS_EVENTS = ["meeting.rtms_started", "webinar.rtms_started", "session.rtms_started"];

rtms.onWebhookEvent(({ event, payload }) => {
  if (!RTMS_EVENTS.includes(event)) return;

  const client = new rtms.Client();
  // set parameters and data callbacks here

  client.join(payload);
});
```

The middle part is what changes between examples. `client.join(payload)` is always the final call, so the callbacks are registered before the client joins.